`UserSchema.parse(raw)` is the example that the mcp-builder skill's Node/TypeScript MCP Server Implementation Guide (SDK v2) gives for building a tool's `structuredContent`, the structured data in its result, from the schema itself. In v2 of the MCP TypeScript SDK, the `outputSchema` that a tool advertises disallows extra fields, which is why the guide advises deriving the data from the schema. The call has a second effect: it also validates the data received from the upstream API.

```typescript
UserSchema.parse(raw)
```